Four of the domain files suggested by the data-context-extractor skill in Anthropic's Data Analyst plugin divide their topics as follows. `revenue.md` covers billing, subscriptions, ARR and transactions. `users.md` covers accounts, authentication and user attributes. `product.md` covers feature usage, events and sessions. `growth.md` covers DAU/WAU/MAU, retention and activation. Each is a separate reference file for a single data domain.